**Is the gap between two variants real?**

One prompt scores slightly above another in an eval of a Claude API application. That gap carries no meaning if it is narrower than the amount scores move between runs. With each case run only once, there is no error bar and no way to make the comparison. The harness therefore needs to run multiple trials per case, known as reps, and to attach intervals to every number it reports.